**Q: Just need the text out of a Word file. How does the claude-agent-sdk-demos docx skill do that?**

With pandoc. When only the text of a .docx file is needed, the docx skill in Anthropic's claude-agent-sdk-demos repository has Claude convert the document to markdown:

```bash
pandoc --track-changes=all path-to-file.docx -o output.md
```

The skill picks pandoc because it gives excellent support for preserving document structure and can show tracked changes, the recorded insertions and deletions in a reviewed document. The `--track-changes` option takes one of three values: `accept`, `reject` or `all`. The command above uses `all` to convert the file with its tracked changes, and writes the result to `output.md`.